A film editor wants to play a rough cut for a client over a video call, with the soundtrack from her computer going along with the picture. The review tool she uses is built on the Zoom Video SDK for Web, and its developer has to add that ability.

In the Zoom plugin's Video SDK reference, sharing the screen with system audio uses the ordinary `startShareScreen` method on the media stream plus an options object. The first argument is the page element used for the share, and the second sets `secondaryAudio` to `true`.

```javascript
const stream = client.getMediaStream();
const shareElement = document.getElementById('share-element');

// Share with system audio
await stream.startShareScreen(shareElement, { 
  secondaryAudio: true 
});
```

When the screening is over, `await stream.stopShareScreen()` ends the share.